**My miniprotein designs all have great interface confidence scores from the structure predictor. Isn't that enough? A colleague said the binder-gauntlet skill would want more.**

Your colleague is right. The binder-gauntlet skill in anthropics/life-sciences holds that a predictor's interface confidence is the field's standard first filter, "and it is only that." It supplies the rest of the computational diligence that a protein-engineering or pharma team expects beside a table of designed binders, in three parts. Part A gathers evidence, with controls, that the binding claim survives checks the design loop did not optimise against. Part B is a developability profile of each design. Part C is an honest dossier that says what was not checked. The skill is target-agnostic and tool-agnostic, using whatever predictors and utilities are installed, though it names common open tools and literature thresholds.